**Retrospective: a dependency-upgrade agent that ran at maximum effort**

Our agent on the Claude API upgrades libraries across repositories and then runs each repository's test suite. We launched it at the highest effort level, where effort is the `output_config.effort` setting that scales thinking and tool-call depth on models that expose it.

*The assumption.* We reasoned that difficult work calls for high effort. That reasoning is unreliable. On one deep-research benchmark, published scores barely moved across `low`, `medium` and `high`, while cost per task rose. Only an effort sweep, which replays the same sample requests at each level, reveals whether extra effort still buys accuracy on a particular workload.

*What we should have expected.* Long-horizon coding does respond to effort. In Anthropic's published runs, every step down cost a single-digit number of pass-rate points and cut cost per task substantially, and the top settings added little for a large multiple of the spend. These results are directional and change with each model release.

*The fix.* The test suites give us a usable failure signal, so the agent now attempts every upgrade at a low setting and repeats only the failing ones at a higher setting. In Anthropic's coding runs, this pattern equaled or slightly exceeded the pass rate of an all-higher-setting run at a little over half the cost, with the failed cheap attempts included in that cost.

*How we account for it.* The change is booked as a saving, and we promise no quality gain from it. The cost model has a line for running the tests that detect failures. The schedule allows doubled wall-clock time for any upgrade that fails its first attempt.